A backend developer on unreliable hotel Wi-Fi asks whether a dropped connection will cut off the output of a long remote command. In the Archil EDGAR demo from anthropics/claude-quickstarts, `sandboxes.py` wraps the Archil Python SDK in three helpers: one creates a sandbox, one runs a command to completion, and one stops and deletes the sandbox. The command helper uses the sandbox's process API, a websocket that streams stdout and stderr while the command runs, and it reattaches if the connection drops.

She also notices a pause at startup. Sandboxes start from the stock `python:3.13` image and install the `ant` and `archil` CLIs at boot, which takes about 30s. Archil publishes its client through an install script pinned by `ARCHIL_CLIENT_VERSION`. For production, the demo's README says to vendor the binary.